A build engineer wants to glance at a week of flaky test runs from her terminal session: green squares for healthy suites, amber for slow ones, red for failures. A Claude Code mod can draw this in a pane with the `Raster` element. `Raster` is a grid made of character cells, each with a color, which makes it a natural fit for a heat map like hers, and also for a sparkline or a game board. The terminal is what draws it. That matters when choosing between the picture elements: `Svg` draws in the Desktop app and the VS Code extension, and a pane returning only an `Svg` opens empty in the terminal. She should also expect approximate shades, since `Raster` rounds each color to a smaller palette.